To find a client's files in Anthropic's commercial-legal plugin (claude-for-legal repository), look in `matters/`: every open matter has its own `<slug>/` folder there, such as `acme-msa-2026`, and every closed matter has a folder at `_archived/<slug>/`. Next to `matters/` is `CLAUDE.md`, the practice profile that applies at practice level. The root that contains both is `~/.claude/plugins/config/claude-for-legal/commercial-legal/`.